Editors at a regional news group ask their archive agent to cross-check four hundred old articles, and then wait, because the agent grinds through them in one long turn. The developer wants the heavy job to continue out of sight while the agent moves on.

Dynamic workflows in Claude Managed Agents (beta) do this. The agent writes a workflow, a program that runs many agents in phases and combines what they return. The server carries it out in the background as a workflow run, so the agent can keep working or end its turn while the run goes on.

The agent needs this `multiagent` setting, plus a `system` prompt line saying when to start a run:

```json
{"type": "multiagent_20261001", "workflows": {"type": "enabled"}}
```

Each agent in the run uses tokens, so the session should have a budget. Amazon Bedrock takes only the `coordinator` type, which can't start runs.